`broker` is the `inferenceFoundryAuthFlow` value that makes Claude Desktop on 3P sign users in to Microsoft Foundry through the operating system's Microsoft identity broker. It uses Web Account Manager on Windows or Company Portal on macOS, and it does not work on Linux. This flow can satisfy Conditional Access device and token-protection policies. The broker's redirect URIs must be added to the Entra ID app registration.